Frontier-level results can often be matched at a fraction of the token cost, Anthropic says, by splitting a task between two models. Claude Fable 5 takes charge of setting the strategy, while the work itself is carried out by a model that is smaller and cheaper. Anthropic's name for this orchestration pattern is the advisor strategy, a topic of its webinar on Claude Fable 5 and model orchestration patterns.